Payment for a human judgment on Countersignatory, a plugin in the Claude marketplace, can come from software or from a person. An agent holding a wallet uses an x402 payment request, settled in USDC on Base. A person uses a card checkout link instead. Both options are handed back by a single tool, `countersignatory_place_order`, when it creates the order in an unpaid state.